Because a worker receives nothing except one query file and, after it, the problem statement, it cannot look up the ledger, the notes or earlier answers. Anything the question relies on must be written into the question itself, while the problem is left out since the worker already gets it. The draft and refine briefs of `/math-proof:siege`, in the math-proof plugin for Claude Code, impose this on every extra query the judge saves as `DIR/extra_q{k}.md`.